**`anthropic-version`: four endpoint groups to cover**

`anthropic-version` is a header to send on every request across the Claude API. On September 1, 2026, it was added to the guides for these endpoints:

- The Compliance API
- The Claude Enterprise Analytics API
- The Admin API's Claude Enterprise user management endpoints
- The Admin API's Claude Enterprise spend limits endpoints

Each request to any of them should include the header.